Say a harness both re-renders its system prompt and trims old tool results. Either edit invalidates later thinking blocks on a Claude API model with preserved thinking, Claude Fable 5.2 for instance. Fix one, replay the captured conversations, and compare the share that break and the turn where they first break against the earlier figures; then repeat for the other. Any behavior-affecting fix, safety fixes aside, is tagged as needing an eval until one exists. This practice is called one diff per cause.